Limiting where Claude fetches from means choosing one kind of list per web fetch tool definition: either the only domains to fetch from or the domains to avoid, never both. Developers using Claude Managed Agents put the chosen list on the agent toolset's `web_fetch` entry, the same place that takes `max_content_tokens` for limiting fetched text. The permitting list is called `allowed_domains`, and the excluding list is called `blocked_domains`.